Accepting a second message from the user takes two changes to Anthropic's Python async tool loop tutorial for the Claude Messages API, which sends just one at the start. Waiting has to stop when the message arrives, whether the loop is holding a `wait` call (leaving it unanswered) or idling after Claude ended its turn. The user's text also has to live apart from the tool results and be placed after them in each `user` message. That second change belongs in the helper that assumes a results-only last message and rebuilds it, `add_results`.